**The `admin` feature of the Anthropic Rust SDK**

The `admin` feature turns on the Admin API methods in the Anthropic Rust SDK. Requests that register, check or attach an Amazon S3 bucket for customer-owned storage, part of the Enterprise Frontier Safeguards beta, go through the Admin API, so a Rust project that makes them needs this feature. Enable it with Cargo:

```bash
cargo add anthropic --features admin
```